**I run cross-team launches and lose hours merging status spreadsheets. What does Asana's Launch Planner agent take over?**

The Launch Planner, one of the Claude-powered Asana AI Teammates, takes on the coordination layer of a cross-functional launch by working inside the workflow. It watches progress across workstreams, flags dependencies, reports on status and proactively raises whatever needs attention. Arnab Bose, Asana's Chief Product Officer, described such launches to Anthropic as inherently complex, with marketing, product, engineering and enablement all aiming at one date and a massive coordination overhead. With the Launch Planner in place, he said, the human program manager stops spending hours stitching spreadsheets together and instead reviews a structured summary and makes decisions.